Linking rep activity in Common Room to Salesforce opportunities, pipeline and closed-won deals takes a fixed order of work: settle the customer's definitions (stages, opportunity types, amount, match rule, timing), count the outcomes, and credit rep actions only as far as the data supports it. The accounts that end up attributed can be stored as a segment. That workflow is packaged as roi-attribution, a skill in the Common Room plugin for Claude, found at `partner-built/common-room/skills/roi-attribution/SKILL.md` in the anthropics/knowledge-work-plugins GitHub repository.